**Can people see what a Claude Code plugin costs before installing it? Mine shows nothing.**

*I've seen a cost section on some plugins while browsing, but the plugin in our own marketplace doesn't have one. Did I forget a setting?*

The difference comes from the marketplace. Plugins in the official Claude Code marketplace show their cost ahead of install. When a user opens `/plugin`, browses the marketplace's plugin list and selects a plugin, the details pane has a **Context cost** section with an `Every turn:` line and a `When invoked:` line. A plugin in your own marketplace has no **Context cost** section.

You can still measure yours. With the plugin installed or otherwise loaded, run `claude plugin details` with its name in your shell to get the projected token cost.